Dana, an engineering manager, collects three requests in one week. One squad wants every pull request reviewed automatically but refuses to maintain YAML. A developer wants coding sessions to run somewhere other than her slow laptop. The infrastructure group asks about its self-hosted GitHub. Dana assumes one Claude Code product answers all three.

Several products share the Claude Code name, and each request points to a different one. Code Review gives automatic review on every pull request without writing a workflow. Claude Code in the cloud runs Claude Code sessions on cloud infrastructure instead of the developer's machine. The GitHub Enterprise Server integration is for Claude Code with self-hosted GitHub. All three are distinct from the Claude Code GitHub Action (`claude-code-action`), the workflow integration that a team configures through workflow files in its repository.